A wedding photographer keeps a handwritten log of the version of every program on his computer. He started using Anthropic's software and wanted to know whether the agreement he accepted said anything about new versions arriving without his asking for them.

Anthropic's Consumer Terms of Service address this. In the update that took effect on April 15, 2024, Anthropic clarified its terms about software updates, including that it may offer automatic updates to its software. The stated purpose was to ensure that users have access to the latest version. The wording was "may offer," which allows for automatic updates without promising them. For his log, the photographer can note that Anthropic's software may update automatically. The Claude Help Center article "Terms of Service Updates" summarized this point, and the full Terms of Service contain the exact wording on software updates.